**One or two Helm values to edit for longer sessions**

Letting a self-hosted Claude Managed Agents server on Kubernetes read larger threads takes more container memory, since the default event read limit (`limits.max_event_read_bytes`) follows the memory limit. The server Helm chart starts at 6 GiB. An operator increases `server.resources.limits.memory` and then applies the change to the servers. A second edit is needed only in deployments that have set `server.goMemLimit`, which has to go up as well.